# Questions and answers: addressing Claude Code subagents by name

Each subagent in Claude Code, an assistant that works in its own context window, has a name. That name is used both to call on it and to shut it off.

**How do I make a subagent with persistent memory look at its notes first?**
@-mention it and say so. Persistent memory is the directory enabled by the `memory` frontmatter field, which works only while auto memory is on.

```text
@agent-code-reviewer Review this PR, and check your memory for patterns you've seen before.
```

**When do I ask it to record what it found?**
Ask in the prompt that starts the task:

```text
@agent-code-reviewer Review this PR, then save what you learned to your memory.
```

**Do the hooks in its frontmatter fire when I @-mention it?**
Yes. They fire for a spawn through an @-mention or the Agent tool, and also when the agent is the main session via `--agent` or the `agent` setting, where they run alongside hooks from `settings.json`. A project-level subagent's hooks first need the workspace trust dialog accepted for the folder holding the agent file.

**How do I keep Claude from starting one with the Agent tool?**
List it under `permissions.deny` in settings as `Agent(subagent-name)`, matching its name field, with one rule for each subagent:

```json
{
  "permissions": {
    "deny": ["Agent(Explore)", "Agent(my-custom-agent)"]
  }
}
```

**Does that work on built-in subagents?**
It works for both built-in ones, such as Explore, and custom ones.

**Is there a CLI equivalent?**
Pass the rule to `--disallowedTools`:

```bash
claude --disallowedTools "Agent(Explore)"
```